**What `allowManagedPermissionRulesOnly` leaves open in Claude Code**

`allowManagedPermissionRulesOnly`, a Claude Code managed setting that limits which non-managed permission rules apply, still lets a developer add two kinds of allow rules that widen the sandbox. The first is `WebFetch(domain:...)` rules, which an administrator stops by setting `allowManagedDomainsOnly` to `true`:

```json
{
  "allowManagedPermissionRulesOnly": true,
  "sandbox": {
    "network": {
      "allowManagedDomainsOnly": true
    }
  }
}
```

The second is `Edit` rules. Those in a developer's user settings or `--settings` file can't be locked out.